For a market-research dashboard, a developer wrote a word counter to log what each Claude request consumes, covering requests where Claude searches the web and crunches survey numbers. The logged totals are guesses, and the developer wants real figures.

The Claude API already reports them. A tool use request, like any other request, returns a response whose `usage` metrics give both the input and the output token counts. Logging `usage` from every response replaces the word counter.

Tokens are not always the whole cost. Some server tools, which Anthropic runs on its own infrastructure, add usage-based charges on top of tokens. Web search and code execution both do, each at its own rate; web search is charged per search performed. The dashboard's cost log needs the `usage` token counts, priced at the model's current rates, plus those tool charges.